Prompts and responses from an agent session on Anthropic's service are stored by Anthropic along with the rest of the session's data. Zero Data Retention (ZDR) therefore doesn't apply to them, even in a workspace on Enterprise Frontier Safeguards (EFS, in beta), whose coverage excludes that data. A second limit is availability, since only some EFS workspaces can run sessions. Together these make EFS support for Claude Managed Agents partial.